# Worked example: finding and closing a ping leak on k3s

An operator runs self-hosted Claude Managed Agents on a k3s cluster with kube-router. That network plugin is one that lets pings bypass network policies, so code in a sandbox pod could send data to any address inside a ping, no matter which `egress.mode` the sandbox chart uses.

She lists the sandbox pods with their addresses:

```bash
kubectl -n cma get pods -l anthropic.com/role=sandbox -o wide
```

The test needs two running pods in which no session has run a command. She has none, so she starts two sessions of an agent without tools and sends each one a message. Then she pings the second pod from the first pod's `worker` container:

```bash
kubectl -n cma exec <first-pod-name> -c worker -- ping -c 2 -W 2 <second-pod-address>
```

Three outcomes are possible. A report of `100% packet loss` means pings are blocked. Some other error proves nothing, and she would fix it and test again. In her case the ping is answered, so pings need blocking.

The standard rules match `veth+`, where `veth` stands for the prefix of the pods' interfaces shown by `ip link`. Her interfaces have a `master`, `cni0`, and in that case the master's name replaces all of `veth+`:

```bash
iptables -w -t mangle -I PREROUTING 1 -i cni0 -p icmp --icmp-type echo-request -j DROP
ip6tables -w -t mangle -I PREROUTING 1 -i cni0 -p ipv6-icmp --icmpv6-type echo-request -j DROP
```

She runs both commands on each sandbox node and arranges for every node to run them at each boot. A repeat of the ping now reports `100% packet loss`.